A developer writing an internal ticket-routing tool also maintains the runbook for retiring Slack channels that Terraform manages for Claude. Her draft says to always switch Claude off first, and a colleague asks whether that step holds in every setup.

It has one exception. The Claude Tag API, which Anthropic's Terraform provider calls and which is in beta for Claude Enterprise organizations only, usually refuses a removal while Claude is on. With a restricted compliance configuration, though, removal works while Claude is on, so `enabled` should not be changed.

The runbook therefore branches at the first apply on the `anthropic_beta_claude_tag_slack_channel` resource:

- **Usual case:** set `deletion_protection = false` on the resource and `enabled = false` in `settings`.
- **Restricted compliance configuration:** set `deletion_protection = false` and leave `enabled` as it is.

In both branches, a second `terraform apply` after deleting the resource block destroys the resource.